A code-review bot moves from Claude Opus 5 to Claude Opus 5.6. Its requests never specified how deeply Claude should reason, and the maintainer wants to know whether the unstated setting carried over.

It did not. On Claude Opus 5.6, Claude Sonnet 5.6, and Claude Opus 5.5, thinking is always on, and its depth is controlled with the Claude API's `output_config.effort` parameter. The default on these three models is `medium`, while Claude Opus 5 defaults to `high`. The bot therefore went from `high` to `medium` with no edit to its parameters. To request `high` again, the maintainer states it in the TypeScript SDK call:

```typescript
const response = await client.messages.create({
  model: "claude-opus-5-6",
  max_tokens: 16000,
  output_config: { effort: "high" },
  messages: [{ role: "user", content: "Review this function for bugs: ..." }],
});
```